Back from ten days of leave, Callum, an account director, faces a problem: his team kept working on a dozen clients' ads, and he has a meeting in an hour. He needs to see what was switched on, what was switched off and where the money shifted, biggest items first.

In the Whatagraph Marketing plugin for Claude, `account-changes` is built for that question. It shows what changed in the ad accounts at four levels: campaigns, ad sets, ad groups and ads. It picks out those that started, stopped or moved spend sharply, and it organizes them by client. The results are ranked by how much spend is at stake, so with little time Callum can read from the top and meet the changes involving the most money first.